**Q: Who is Qonto, and what kind of customers does it serve?**

Qonto is a medium-sized financial services company based in the EMEA region (Europe, the Middle East and Africa). According to Anthropic's customer case study on the company, more than 600,000 businesses across eight European markets run their banking and bookkeeping on Qonto. Those customers run their own businesses: they are solopreneurs, freelancers, newly created companies and small teams, and few of them have a finance team behind them. Sophie Cornay, Business Unit Manager of Qonto's AI Lab, described them this way: "They are not finance experts and they don't want to be."